**Q: Would KnowBe4's Claude monitoring mean rolling out software to every laptop? And is it generally available?**

There is no on-device software to deploy. KnowBe4 Agent Risk Manager uses the Claude Compliance API to inventory AI agents and Claude usage, map activity back to its human, system, or agent source, and detect risks such as prompt injection, sensitive information disclosure, excessive agency, and unbounded consumption. General availability is planned for November 2026.

The Compliance API is the interface that security platforms build on to monitor Claude activity, and it is available to Claude Enterprise plans and Claude Platform customers. On Claude Enterprise, only the Primary Owner can enable it. KnowBe4 has a setup guide for the integration.